A training coordinator wants Claude to summarize an Excel attendance sheet and a PowerPoint deck. Her agency uses Claude for Government but has not made Cowork available, and her administrator assumes that spreadsheets and slides will have to wait until it does.

They don't have to wait. Chat in Claude Desktop handles this through **Advanced file analysis in Chat**. Claude opens some attachment types, such as Excel and PowerPoint, by running code inside the sandbox, which is the dedicated local virtual machine that Claude Desktop uses for shell commands and model-written code. An agency does not need to make Cowork, the mode for longer tasks with a workspace folder, available to get this capability.

The administrator can leave Cowork as it is and look at Advanced file analysis in Chat instead. The coordinator then attaches her workbook and deck to a Chat conversation and asks for the summaries.